Help desk tickets at a pharmacy chain all say the same thing: on Windows PCs, Cowork tasks in Claude Desktop fail with a message that starts "Sandbox required but unavailable". The failures began after a developer tightened Claude Code's settings across the fleet while preparing for the HIPAA configuration on Claude Enterprise.

On Windows, Cowork tasks fail this way when Claude Code's managed settings set both `sandbox.enabled` and `sandbox.failIfUnavailable` to `true`.

The administrator fixes it by removing the `sandbox` block from the Claude Code managed settings that the Windows computers use. Those settings may come from a `managed-settings.json` file or from a registry policy, so she edits whichever one these PCs receive. Removing the block doesn't change where Cowork runs shell commands: it still runs them in its own virtual machine.